An engineer at a 3D-printing quote service is drawing a diagram of what her deployment does on startup when it links a Claude agent to the internal pricing MCP server. She wants to label each arrow, including what gets sent to Anthropic.

For MCP tunnels on Claude Platform (research preview) with programmatic access, the tunnel stack running in her network works like this:

1. It mints short-lived API tokens from her identity provider through Workload Identity Federation.
2. It fetches the tunnel token through the Tunnels API.
3. It generates the CA and the server certificate locally.
4. It registers only the CA's public certificate with Anthropic. The private key never leaves her environment.

Two boxes on the diagram stay with her team. They remain responsible for securing the private keys, and for renewing the server certificate before it expires.